**How to enable cache diagnostics in a two-turn Python conversation**

Cache diagnostics is a Claude API feature that reports where a request's prompt differs from the previous request, which explains unexpected prompt cache misses. These steps use the Python SDK and `claude-opus-5-6`.

**Step 1: opt in on the first call.** Sending the `diagnostics` object is the opt-in. No earlier response exists yet, so set `previous_message_id` to `None` (`null` in JSON).

```python
import anthropic

client = anthropic.Anthropic()
SYSTEM = "You are an AI assistant analyzing a large document. <document>...</document>"

r1 = client.beta.messages.create(
    model="claude-opus-5-6",
    max_tokens=1024,
    cache_control={"type": "ephemeral"},
    system=SYSTEM,
    messages=[{"role": "user", "content": "Summarize section 1."}],
    diagnostics={"previous_message_id": None},
)
```

**Step 2: point the second call at the first.** Keep the same system prompt, append `r1.content` and the new user message, and pass `r1.id`.

```python
r2 = client.beta.messages.create(
    model="claude-opus-5-6",
    max_tokens=1024,
    cache_control={"type": "ephemeral"},
    system=SYSTEM,
    messages=[
        {"role": "user", "content": "Summarize section 1."},
        {"role": "assistant", "content": r1.content},
        {"role": "user", "content": "Now summarize section 2."},
    ],
    diagnostics={"previous_message_id": r1.id},
)
```

**Step 3: handle three outcomes.**

```python
diagnostics = r2.diagnostics
if diagnostics is None:
    print("No divergence detected.")
elif diagnostics.cache_miss_reason is None:
    print("Comparison still pending.")
else:
    print(f"cache_miss_reason: {diagnostics.cache_miss_reason.type}")
```

Because `r2` referenced a previous response, a `None` value here means that no divergence was found. A `diagnostics` object whose `cache_miss_reason` is `None` means the comparison has not finished. In the remaining case, `cache_miss_reason.type` holds the reason.

**Step 4: keep sending the object.** The API stores a fingerprint, the record it uses for comparison, only for requests that include `diagnostics`. A turn that omits it leaves nothing for the next turn to be compared with, so every later call should carry the object with the `id` of the response just before it.